# Decision guide: gateway questions in third-party Claude Desktop deployments

Each entry below matches a need to the place in Claude Desktop that handles it when an organization uses a gateway.

**You manage budgets.** Open "Apps gateway admin" in the user menu, added in v4.23118.0 (2026-11-05). A Claude apps gateway's spend admins use it to set spend limits and pooled budgets, see spend, and export both spend by group and the log of spend limit changes. The entry shows where people use the gateway's own sign-in and `bootstrapUrl` is on the gateway's address.

**You want to see your own allowance.** Look for the "Your usage limits" card in Settings > Usage, from the same version. It lists session and weekly usage limits, provided that you sign in to a gateway in the app and the gateway reports them. It is the wrong place to look for spend limits, which do not show there.

**You want a particular Fable model.** Version 4.23118.1 (2026-11-09) changed the `fable` entry in `inferenceModels` to request the newest Fable model, unless the gateway's `/v1/models` has an ID `fable` or a model tagged Fable. If the requested model isn't served, requests can fail. To choose one, keep `fable` and add an entry with the model's exact ID and `anthropicFamilyTier` set to `fable`.

**Requests fail with a certificate error on macOS or Linux.** In v4.23118.0, Chat and Cowork began ignoring cross-certificates between old and renewed private root CAs. Failures can follow when the gateway's or proxy's issuing CA names one by serial number. Put both roots and that issuing CA in the certificate store, then restart Claude.